A podcast producer tapes interviews over Zoom and wants a control panel in an app, with buttons to begin taping, hold during a coffee break, pick up again and finish. She would also like to let her sound editor, who joins the calls, record too.

Two of the Media APIs in the Zoom Apps SDK (`@zoom/appssdk`) deal with recording. The API reference in the Zoom plugin for Claude shows both:

```javascript
await zoomSdk.cloudRecording({ action: 'start' }); // 'stop', 'pause', 'resume'
await zoomSdk.allowParticipantToRecord({ participantUUID: 'uuid', action: 'grant' });
```

All four buttons call the same method, `cloudRecording`, each with a different `action`: `'start'`, `'stop'`, `'pause'` or `'resume'`. For the editor, the app calls `allowParticipantToRecord` with his `participantUUID` in place of the placeholder `'uuid'` and the action `'grant'`.